The Compliance API local session endpoints, which cover sessions on users' machines, left beta on September 24, 2026, for Claude for Microsoft 365. The change applies to sessions in Excel, PowerPoint, Word, and Outlook. These sessions can be recognized by their `product_surface` values, which begin with `office_agents`.